**What's RIA Sign? I saw it in the Claude marketplace.**

RIA Sign is a plugin listed in the Claude marketplace for electronic document signing via WhatsApp. It lets you send documents out for electronic signature and then track them from Claude. The people who need to sign get the request on WhatsApp, which is what the listing's one-line description refers to: "Electronic document signing via WhatsApp." You connect it with OAuth using your RIA Sign account, and its signatures follow Brazilian law, according to the listing.